"Which key do I paste in?" asks a contractor who has just cloned the infrastructure repository of a wedding-planning concierge and wants to preview changes from a laptop.

No key is needed. At a terminal, the Anthropic Terraform provider (`anthropics/anthropic`, in beta) authenticates to the Claude API through a sign-in with the `ant` command-line tool:

```bash
ant auth login
terraform plan
```

A plain login like this acts in one workspace, which is what Claude Managed Agents resources such as agents and environments need. After the login, `ant auth status` shows the organization ID that the provider block requires as `organization_id`.

Pipelines have their own recommended route, a Workload Identity Federation profile. An API key comes last: it's for cases where neither a federation profile nor `ant auth login` works, and even then it stays out of the provider block.